An integration engineer plans to add support for another cloud provider to the Anthropic C# SDK and asks what the existing provider clients do that hers must copy.

The CLAUDE.md contributor guide in anthropics/anthropic-sdk-csharp names four things that the Bedrock, Vertex, Foundry, AWS and Google Cloud clients do, and says a new platform client needs all four:

1. Null out the base client's environment-resolved `ApiKey`/`AuthToken`, so these first-party credentials never reach a third-party host.
2. Keep scheme, host and port (`Uri.Authority`) when rewriting URLs.
3. Honour `ClientOptions` (timeout, retries, headers) rather than `HttpClient` defaults.
4. Use the header and scheme casing that the provider expects.

The guide files omissions here under common mistakes, as leaking first-party credentials or dropping client options in platform clients.